For a public library's ask-anything research kiosk, a patron who gets no answer has been failed, however good the other answers are. The developer wants model scores that treat a missing report that way.

Anthropic published that view of its November 3, 2026, DeepResearch Bench II runs. Over all 50 tasks, with a refused or stopped attempt counted as 0, Claude Sonnet 5.5 at `high` effort scored 56.8% and Claude Opus 5.5 at `medium` 54.6%. Claude Fable 5.1 scored 54.7%, 56.6%, and 57.0% at `low`, `medium`, and `high`. Against Claude Sonnet 5.5, Claude Opus 5.5 differed by -2.2 points (95% interval -7.6 to 3.2) and Claude Fable 5.1 at `high` by 0.2 (-5.5 to 5.9). Both intervals include zero, so the lead those models held on the 44 fully graded tasks disappears.

Claude Sonnet 5.5, at $1.11 USD per task, is the one to trial first on Claude Platform.